Tidying her list of tools, a contracts manager picks one she rarely touches and asks for it to be removed. She hasn't noticed that it came bundled with the main product and was not a community add-on.

The Legal Builder Hub plugin in Anthropic's claude-for-legal repository has an `uninstall` skill for removing community skills, and one of its rules addresses this mistake: "Never uninstall a first-party plugin's skill." The 12 core plugins that ship with claude-for-legal are off-limits from the command. The test is the file location. If the named skill resolves to a path inside one of those 12 plugins, Claude is told to refuse. The command is limited to community skills that were installed through the hub.